**A pairing session: from AWS credentials to a Java reply from Claude**

*Junior:* I have an AWS account with programmatic access. What else does Amazon Bedrock's `bedrock-runtime` endpoint need before I write code?

*Senior:* The AWS CLI, no older than `2.13.23`, and credentials. The AWS configure command sets them. If you need to find yours, the AWS dashboard has them under **Command line or programmatic access**.

*Junior:* How can I tell that they work?

*Senior:* Run `aws sts get-caller-identity`. That check closes the CLI setup.

*Junior:* It passed. How does Anthropic's Java SDK know to use Bedrock?

*Senior:* Through a backend. Import `BedrockBackend` from `com.anthropic.bedrock.backends` and give it to the builder:

```java
AnthropicClient client = AnthropicOkHttpClient.builder()
    .backend(BedrockBackend.fromEnv())
    .build();

MessageCreateParams params = MessageCreateParams.builder()
    .model("global.anthropic.claude-opus-4-6-v1")
    .maxTokens(1024L)
    .addUserMessage("Explain recursion in one sentence.")
    .build();

Message response = client.messages().create(params);
response.content().stream()
    .flatMap(block -> block.text().stream())
    .forEach(textBlock -> IO.println(textBlock.text()));
```

The last three lines pull the text blocks out of the reply and print them.

*Junior:* Any catch with that model ID?

*Senior:* It names Claude Opus 4.6. Models numbered 4.6 or lower don't support API version `2026-10-21` on Bedrock, and the latest SDK sends that by default, which can give you a 400. Keep `anthropic-java` and `anthropic-java-bedrock` at major version 2.

*Junior:* Our lead asked whether an AWS customer has an option that Anthropic runs itself.

*Senior:* Claude Platform on AWS. Anthropic is the operator, billing is handled through AWS Marketplace, and features typically become available the same day. It can be chosen in place of `bedrock-runtime`.